**Shrinking the blast radius of an injection**

Limiting the damage from a prompt injection that succeeds matters as much as stopping one, in Anthropic's view. The way to shrink that blast radius is to withhold capabilities the task never calls for: no email client for an agent that sends no mail, and no download access for one that needs no files. "Scope the agent's permissions" is how Anthropic labels this recommendation in "Best practices for computer and browser use with Claude," published May 13, 2026.